The interview guide of the launch-your-agent skill (`interview.md` in anthropics/launch-your-agent) states its working rule as "Start from the defaults, build what the job needs." The interview is meant to discover what the founder's v0, the first version of their Claude Managed Agent, requires beyond the starting point. Two mistakes are ruled out. The interviewer should not ask about every primitive (every configurable building block), and should not gatekeep the primitives that the job genuinely needs.